Customer silence on a request for quote can be mishandled in two directions. Declining the job because a timer ran out is one. Letting the inquiry fade from view is the other, and it adds to the unbid book of RFQs that aged out without a bid. The prescribed handling avoids both: once the configured interval passes, the inquiry is surfaced as stale together with its provisional recommendation and open questions, and it stays open. Claude is given this rule by the `customer-inquiry-intake` skill in Anthropic's Claude for Manufacturing plugin.